**Summary-only restart from the helper's params**

The SDK thread helper's params hold the fields and conversation for starting a new Claude message thread (beta). After compaction at a token threshold (Claude API, Claude Platform on AWS, Claude in Microsoft Foundry), use them to send only the summary:

1. Confirm that the `compaction` block's `content` is not `null`.
2. Set `messages` to an `assistant` message containing only that block.
3. Start the new thread.

When `stop_reason` is `"refusal"`, the helper has taken back the messages from that call, so add them to your next request.